A real-estate listings backend has Claude API calls scattered over dozens of files. The developer has been searching by hand for old model names and keeping a spreadsheet of suspicious parameters ahead of a move to Claude Sonnet 5.6.

Claude can help with this work through the `/claude-api` command. A cautious first step asks for a list of what would break and tells Claude to leave the files alone:

```text
/claude-api list what breaks moving to claude-sonnet-5-6. Don't edit code.
```

Once the developer has reviewed that list, a second prompt migrates the existing project:

```text
/claude-api migrate this project to claude-sonnet-5-6
```

The prompts serve different moments. The first checks for breakage with no changes made, which replaces the spreadsheet. The second has Claude help carry out the migration. Both name the target by its model ID, `claude-sonnet-5-6`.